# Exercise: will Test setup catch it?

**Test setup** is the Claude Console's check of an Amazon S3 bucket connected for customer-owned storage, the Enterprise Frontier Safeguards (EFS, in beta) feature that keeps Sealed Safety Data in your own cloud account. Each bucket below was built with a team's own tooling from the CloudFormation template that the **Connect storage** dialog provides. Decide whether the test catches the difference from the template.

1. Default encryption names the KMS key by an alias ARN.
2. An extra lifecycle rule expires objects.
3. One of the template's required lifecycle rules is absent.
4. The key has rotation off.
5. The key policy lacks the permission for Amazon S3.
6. The S3 Inventory configurations weren't copied.

## Answers

1. **Caught.** Only the key ARN passes. An alias name or a bare key ID fails as well.
2. **Caught.** Copy the template's lifecycle rules and add none.
3. **Caught.** A missing required rule fails the test.
4. **Not checked.** The test confirms only that Anthropic can use the key through Amazon S3. The key should match the template: symmetric, single-region, rotation on, in the bucket's AWS account and region.
5. **Not checked.** The test doesn't examine the key policy. The template's policy lets your account administer the key and lets Amazon S3 call `kms:GenerateDataKey` for this account and bucket, so that S3 Inventory can deliver its daily reports.
6. **Not checked.** Copy them from the template and compare them yourself.

The bucket policy, also copied from the template, is checked in part. The test looks only at the two statements that refuse other setups' roles, and the remainder is yours to compare.